Knowing whether a failed deletion removed anything depends on the status code. For a project in claude.ai's new projects experience, a 429 or a 503 without an error code may follow the loss of some sessions, so the project could be partly gone. The outcome that guarantees nothing was deleted is a 409 Conflict caused by a session that blocks the delete. Both behaviors belong to Delete project in the Compliance API, which is limited to Claude Enterprise organizations.